**Stopping "Sure, here you go" intros without an assistant turn**

*We used a trailing assistant message for three jobs: skipping chatty intros, reminding the model of context, and resuming cut-off text. Where does each go on Claude Haiku 5.5?*

Claude Haiku 5.5 rejects that trailing assistant message (a prefill) with a 400 error, so `messages` must end with a user turn. To avoid preambles, ask for a direct answer in the system prompt. Context reminders belong in the user turn. Continuations move to the user message too, with the partial text included, for example:

```text
Your previous response was interrupted and ended with `[previous_response]`. Continue from where you left off.
```

Substitute the interrupted text for `[previous_response]`.